After a pause in polling, a consumer of Claude organization events needs everything newer than its saved cursor. The Compliance API's Activity Feed handles this with forward paging: request pages by `before_id`, continue until a response has `has_more` set to `false`, and take that last response's `first_id` as the cursor for next time. Within the results, the most recent activity comes first, and activities sharing a `created_at` value are ordered by activity ID.